**Why isn't `anthropic-ratelimit-requests-limit` always 600 on my Compliance API responses?**

Two kinds of request are subject to a lower, specific limit in addition to the shared one of 600 requests per minute for each parent organization, and their headers can report that lower limit. They are the Security posture endpoint and the remote session list called with `order_by=updated_at`.

For these requests, the `anthropic-ratelimit-requests-*` headers follow a two-step rule. If one of the two limits refused the request, the headers describe that limit. If neither refused it, the headers describe whichever of the two has fewer requests left.

So the values can refer to the shared limit on one response and the specific limit on the next, even for identical calls.